Running Claude Tag sessions can end after an API write, and the timing depends on the level written. Following a workspace change, no session stops immediately; one in an inheriting channel may stop at its next incoming message. Following a channel change, including one made by Set Up Slack Channel, sessions may end in the background without the response waiting for them. In the Claude Tag API (beta, Claude Enterprise only), both patterns come from changing `guest_policy`, which governs Claude's behavior around Slack guests.